Newly hired as an administrator at a publishing house, Amara finds an entry called `github-actions` in the company's Anthropic organization. She is asked to correct its address and wants to know what the entry is first.

It is a federation issuer. In the Claude API this is the `BetaFederationIssuer` object, whose `type` is `"federation_issuer"`. It records a registered external OIDC identity provider that the organization trusts for the RFC 7523 jwt-bearer grant, in which a JWT from that provider is presented as an assertion. The object's `issuer_url` must match the `iss` claim in the JWT exactly, for example `https://token.actions.githubusercontent.com`.

Amara therefore copies the `iss` value character for character from a token that the provider issued. She sends it as `issuer_url` to the beta endpoint `POST /v1/organizations/federation_issuers/{federation_issuer_id}`, using an OAuth access token with the `org:admin` scope. An Admin API key is not accepted there.